A Go bot that comments on pull requests starts without complaint after an upgrade, yet every call to Claude fails. Its setup supplies a key and also names a saved login:

```go
client := anthropic.NewClient(
	option.WithAPIKey(apiKey),
	option.WithProfile("work"),
)
```

The Anthropic Go SDK v2, which uses API version `2026-10-21`, allows one credential per client. It comes from `option.WithAPIKey`, `option.WithAuthToken`, `option.WithConfig`, `option.WithProfile` or `option.WithFederationTokenProvider`. Passing two of these to `anthropic.NewClient` is an error. Because `NewClient` has no error return, construction looks fine and the error appears on each request the client makes. In v1 this same code sent the API key and logged a warning.

The bot works again once it passes only the option it wants:

```go
client := anthropic.NewClient(option.WithAPIKey(apiKey))
```